**I'm new to Claude Enterprise admin work. I can't find Tunnels under Organization settings, and a colleague at another company sees the page but can only archive and revoke. Are these bugs?**

They're two different situations, and each has an explanation.

When the **Tunnels** page for MCP tunnels is absent from **Organization settings** in claude.ai, or its link lands on a different settings page, check two things. First, you must be an Owner in an organization on the Enterprise plan. Second, no compliance configuration may rule out tunnels. If both conditions are met, ask your Anthropic account team for access to MCP tunnels.

Your colleague's view is expected behavior for an organization that has lost the use of tunnels. In that state, the page permits only archiving and revoking.